Every Friday, a nonprofit's program manager copies discussion threads out of Slack, downloads documents from Google Workspace into a folder, and only then asks Claude to build the weekly update. The gathering takes longer than the writing did.

She is already using Claude Cowork, which executes multi-step tasks on a user's behalf, but she is leaving out connectors. Connectors link Cowork to a user's apps, services, and data sources, and Cowork is most powerful when it is connected that way. Slack, Google Workspace, and M365 (Microsoft 365) are examples of tools that connectors reach. They give Claude the tools to do delegated work, so her next step is to connect Slack and Google Workspace instead of collecting material by hand. Cowork is available on paid Claude plans: Pro, Max, Ultra, Team, and Enterprise.